**Q: Can Claude see my own OKX holdings through this plugin? How does it get access?**

It can, via OAuth, which is the authorization method that the OKX-Global-ATK-Simple listing in the Claude marketplace names for portfolio access. With it, the connector lets you monitor your own portfolio on the OKX exchange. The listing gives five things that this monitoring covers: balances, positions, earn holdings, transaction history and fees. Earn holdings relate to OKX's earn offerings, which the listing describes as flexible savings, on-chain staking and lending. The connector is read-only, so this feature is for viewing your account data.